Grace, a student building her first AI tool connector, has learned that a weather-data server relies on the login service at `https://auth.example.com`. The address is just a host name with nothing after it, and she needs to know where to ask for that service's endpoints.

Her connector is a Model Context Protocol (MCP) client, so the MCP specification 2026-07-28 supplies the answer. The address is the issuer URL, which identifies the authorization server. For an issuer URL without a path component, clients MUST try:

1. OAuth 2.0 Authorization Server Metadata: `https://auth.example.com/.well-known/oauth-authorization-server`
2. OpenID Connect Discovery 1.0: `https://auth.example.com/.well-known/openid-configuration`

Grace's code should include both addresses, starting with the OAuth one, so that it works with either kind of metadata. This two-item list applies to issuers with no path. An issuer such as `https://auth.example.com/tenant1` uses a different, three-step order.